**Q: We have token counts for all our prompts from Claude Opus 4.6. I assume those numbers carry over to Claude Fable 5, since the text is identical?**

They don't carry over. Claude Fable 5 and Claude Mythos 5 use the tokenizer introduced with Claude Opus 4.7, and Claude Opus 4.6 predates it. The tokenizer is what splits text into tokens, and this one produces roughly 30% more tokens from the same text than models before Claude Opus 4.7 do.

Treat 30% as an estimate only, because the exact increase depends on the content and the shape of your workload. To get real figures, send your prompts to the token counting API with `model: "claude-fable-5"`, which measures them under the newer tokenizer.